Two lawyers compare notes. One works in-house and has never been asked which matter her contract summaries belong to. The other was asked exactly that this morning and wonders why their experiences differ.

The difference lies in a setting read by the stakeholder-summary skill in the commercial-legal plugin of Anthropic's claude-for-legal repository, a skill that condenses contract reviews for business readers. It tells Claude to check `## Matter workspaces` in the practice-level CLAUDE.md. When `Enabled` is `✗`, the default for in-house users, practice-level context is used and the matter machinery stays invisible.

When workspaces are enabled but no matter is active, the skill has Claude ask: "Which matter is this for? Run `/commercial-legal:matter-workspace switch <slug>` or say `practice-level`." The second lawyer can answer by switching to a matter with that command or by replying `practice-level`.